**Q: My code ran the tool Claude asked for. I assume the output goes back as an assistant message, since it continues Claude's turn?**

No, it goes in a subsequent `user` message. In the Claude API, after you run a client tool with the `input` from Claude's `tool_use` block, you return the outcome as a `tool_result` content block. Its `tool_use_id` is the `id` of the `tool_use` block that you are answering. If Claude called `get_stock_price` with `{"ticker": "^GSPC"}` under the id `toolu_01D7FLrfh4GYq7yT1ULFeyMV`, the content of your next `user` message could be:

```json
[
  {
    "type": "tool_result",
    "tool_use_id": "toolu_01D7FLrfh4GYq7yT1ULFeyMV",
    "content": "259.75 USD"
  }
]
```

The `content` field carries what the tool produced, here a price.